**How to plan an upgrade of the Anthropic Python SDK from 0.84.0 to 0.94.0**

Ten feature releases separate these two versions of the Anthropic Python SDK. Work through the areas below to see what the upgrade adds and what 0.84.0 already had.

1. **Review thinking settings.** The thinking display setting reached general availability in 0.85.0 (2026-03-16).

2. **Revisit error and stop handling.** `APIStatusError` received an error type field in 0.87.0 (2026-03-31). Message responses received structured `stop_details` in 0.88.0 (2026-04-01).

3. **Check your Bedrock setup.** Automatic inference of the AWS Region dates from 0.56.0 (2025-07-01), so you already have it. The upgrade brings Bedrock API key authentication, added in 0.88.0 (2026-04-01), and the Bedrock Mantle client, created in 0.91.0 (2026-04-07).

4. **Check your Vertex endpoint.** The global region endpoint has also been supported since 0.56.0 (2025-07-01). New to you are the US multi-region endpoint from 0.89.0 (2026-04-03) and the EU region from 0.94.0 (2026-04-10).

5. **Update your model list.** Version 0.80.0 (2026-02-17) released `claude-sonnet-4-6`, which puts it before your starting point. Support for `claude-mythos-preview` arrived in 0.90.0 (2026-04-07).

6. **Decide on agent features.** Claude Managed Agents support landed in 0.92.0 (2026-04-08). The advisor tool was added as a beta in 0.93.0 (2026-04-09).

If you continue past 0.94.0, budget for version 1.0.0 (2026-08-20), which upgraded the client to httpx2 and included some minor breaking changes. Version 2.25.0 (2026-12-22) also affects step 2: it made `stop_details` a union in the beta types, so code using those types should check its type before reading a refusal's fields.